A backend developer named Kwame has just cloned anthropics/anthropic-sdk-python on a fresh laptop. He wants to fix a bug, but he doesn't know which interpreter version the project expects and would rather not juggle several installations by hand.

The project's CONTRIBUTING.md recommends `uv`, the tool the repository uses to manage dependencies. Its stated reason fits Kwame's worry: `uv` automatically provisions a Python environment with the expected Python version. The quickest setup is the bootstrap script:

```sh
$ ./scripts/bootstrap
```

If Kwame would rather install `uv` manually first, he can do that and then run:

```sh
$ uv sync --all-extras
```

Either route sets up the development environment for the Anthropic SDK for Python.